**Q: What do the SEO and email commands in Anthropic's Marketing plugin cover?**

The SEO command is `/seo-audit`. It runs a comprehensive SEO audit with five parts: keyword research, on-page analysis, content gaps, technical checks and competitor comparison.

The email command is `/email-sequence`. It designs and drafts multi-email sequences for nurture flows, onboarding, drip campaigns and more.

Both belong to the Marketing plugin in the GitHub repository anthropics/knowledge-work-plugins, which is primarily designed for Cowork, Anthropic's agentic desktop application, and also works in Claude Code.